"Which brokers accumulated TLKM over the last month?" and "Show foreign net buy for BBCA this week" show the kind of request a user can make to Claude about Indonesia Stock Exchange data. So do "Summarize my portfolio performance" and "Who are the biggest shareholders of BBRI?". All four are the sample prompts published in the marketplace listing of the Invezgo connector for Claude.